Before an AI-driven code modernization runs, an enterprise needs three answers: what stack and behavior the new code must have, what conditions make a change correct in that end state, and by what path approved changes reach production at the rate they are produced. Anthropic's forward deployed engineers give each answer a name. The required stack and behavior are called the target, the correctness conditions form the certificate, and the route to production for certified changes is the promotion policy. These definitions appear in the September 2026 article "How to prepare for AI-driven code modernization projects."